Disabling a Compliance Access Key or Admin API key is reversible, while deleting one is not. For a Claude Compliance API integration, the practical result is that a disabled key returns to service once someone re-enables it, and a deleted key has to be replaced by creating another. Requests made with a key in either state fail with status 401, type `authentication_error`, and the message `API key has been deactivated.`